**Q: While poking around in anthropic-sdk-typescript I found an `x-stainless-helper` header value whose name bugs me. Would anyone mind a small cleanup PR that gives it a better name?**

They would. The repository's CLAUDE.md file, which gives contributors the rules that reviews most often come back to, says not to rename an `x-stainless-helper` value. It gives two connected reasons. The values are shared with the other Claude SDKs, so they don't belong to the TypeScript SDK alone. Telemetry also matches on them, which means it depends on the names as they are written. Leave the existing name unchanged, and when you need to merge values into this comma-joined header, do it through the existing helper.